A build engineer wants Claude Code on her automation servers to pick up a particular Anthropic credential profile. She added the profile name to the organization's central configuration, yet the sessions don't pick it up.

The variable is in the wrong place. To use Anthropic profiles or federation credentials in Claude Code sessions that support them, she should set `ANTHROPIC_PROFILE`, `ANTHROPIC_CONFIG_DIR`, or the federation variables (such as `ANTHROPIC_FEDERATION_RULE_ID`) in the shell or service that starts Claude Code.

These variables belong outside both kinds of managed `env` block: server-managed settings, which Anthropic's servers deliver on Teams and Enterprise plans, and endpoint-managed settings, which come from MDM or a managed settings file. On a direct connection to `api.anthropic.com`, Claude Code checks for these credentials before either block applies, so it can miss values set there. Moving the variable from the console to MDM would not fix her problem.